# Two compliance activities that track a Centralized Management setup

The Claude Compliance API lists a tenant's activities at `GET /v1/compliance/activities`. Two activity types follow a parent organization's Centralized Management setup, one at the level of the setup itself and one at the level of an individual organization's approval.

**The setup as a whole.** `parent_organization_centralized_management_setup_updated` is recorded when the setup changes: it was started or abandoned, its proposed administrators changed, its remaining organizations were force approved, or it completed. The field `parent_organization_id` names the parent organization whose setup changed. Its `action` takes one of ten values:

- `started`, `restarted`, `abandoned`, `completed`
- `nominee_added`, `nominee_removed`, `nominee_role_changed`
- `force_approved`, `child_joined`
- `unspecified`

**One organization's approval.** `parent_organization_centralized_management_organization_updated` is recorded when an organization's approval of its parent's setup changed, or when that organization's administrators were reminded to approve. Here `parent_organization_id` names the parent organization running the setup, with a value such as "parent_org_01HX...". The `action` field says how the approval changed and has six possible values:

- `approved`, `approval_withdrawn`
- `force_included`, `joined`
- `reminder_sent`
- `unspecified`

The two lists contain similar-looking names that belong to different types. `force_approved` and `child_joined` are setup actions, while `force_included` and `joined` are approval actions. Only `unspecified` appears in both, so a consumer reads `type` before it interprets `action`.

A request for both types uses the `activity_types[]` filter, which cannot be combined with `exclude_activity_types[]`:

```http
GET /v1/compliance/activities?activity_types[]=parent_organization_centralized_management_setup_updated&activity_types[]=parent_organization_centralized_management_organization_updated
```